**We host our own Microsoft 365 MCP server at an internal address, so I assume it doesn't count as recognized and users always get prompted?**

The address doesn't decide it. In Claude Desktop on 3P 20.12914.0 or later, a remote server at any address qualifies if its `managedMcpServers` entry has `transport` set to `http` and a `name` of `Microsoft 365`, `microsoft-365`, `microsoft_365`, or `m365`, in any letter case.

Then up to 23 of the read-only tools in Anthropic's Microsoft 365 server run without a prompt in the Claude tab when they have no `toolPolicy` entry. Examples are `outlook_email_search`, `sharepoint_search`, `chat_message_search`, and `read_resource`. Check which account the server uses: with one account for everyone, Claude can read whatever that account can read.